# The Current Organization and Its API Keys in the Claude API's Beta Organization API

The Claude API's beta Organization API groups together endpoints that concern an organization as a whole. The simplest is Get Current Organization, `GET /v1/organizations/me`. Its path carries no organization ID; the call returns information about the organization associated with the API key that authenticated the request.

Several endpoints operate on the organization's API keys, and they share the base path `/v1/organizations/api_keys`:

```
GET  /v1/organizations/api_keys                       List API Keys
GET  /v1/organizations/api_keys/{api_key_id}          Retrieve API Key (Admin API)
POST /v1/organizations/api_keys/{api_key_id}          Update API Key
POST /v1/organizations/api_keys/{api_key_id}/enable   Enable API Key
```

Retrieve and Update use the same path and differ only in method: `GET` reads a key's information and `POST` updates the key. Appending `/enable` gives Enable API Key, which switches a disabled key back on.

Retrieve API Key comes with specific conditions. It belongs to the Admin API and must be called with an Admin API key. It finds a single key in the organization by that key's ID, and it is meant for programmatic key management. The key's secret value is never part of what it returns. People who want to view or create their own API keys do so on the API keys page of the Claude Console.

Organization roles are described by the `BetaOrganizationRole` type, which takes one of nine string values: `"admin"`, `"billing"`, `"claude_code_user"`, `"developer"`, `"managed"`, `"membership_admin"`, `"owner"`, `"primary_owner"` or `"user"`.